`display: "summarized"` is the thinking configuration setting that makes Claude's summarized thinking visible, which is useful when debugging the computer use tool. While generating actions, Claude might make mistakes or hallucinate specific screen coordinates, and the summary helps you follow its reasoning and spot potential issues. The models that support `computer_toolset_20260801`, such as Claude Opus 5.5, omit thinking text by default, so set this field on the thinking configuration:

```json
"display": "summarized"
```